**How to Connect the Polywhaler Plugin to Claude**

Polywhaler follows the large trades, called whale trades, that sit behind prediction markets. Its plugin in the Claude marketplace lets Claude look up such trades on Polymarket and Kalshi, identify the wallets that made them, and read Polywhaler's analysis of the flow. These steps cover what to settle before and during setup.

**Step 1: Check the account.** The plugin requires a Polywhaler account on the Quant plan.

**Step 2: Add the plugin.** The marketplace listing has an "Add to Claude" button.

**Step 3: Decide on the watchlist permission.** The watchlist holds the wallets you follow and shows where they agree. Claude can also follow and unfollow wallets on your behalf, but only if you allow that when you connect.

**Step 4: Know what the connection cannot do.** The watchlist is the single exception to a read-only toolset. Every other tool only reads data. No Polywhaler tool can place orders, move money or access a trading account, so Claude can research trades through the plugin but cannot make them through it.

**Step 5: Plan around the quota.** The Polywhaler account has a daily API quota, and every tool call counts as one request against it. A question that leads Claude to call three tools therefore uses three requests.